For an arm64, musl-based container pinned to release `2.1.309`, the binary comes from this address:

```
https://downloads.claude.ai/claude-code-releases/2.1.309/linux-arm64-musl/claude
```

The first variable path segment is a release number taken from the changelog. The second names the Linux build, either `linux-x64` or `linux-arm64`, plus `-musl` only when the image is musl-based. The file is the native `claude` binary of the standard Claude Code release, which an organization wraps in its own image to run the Claude apps gateway.